# Troubleshooting Claude Code: a required step gets skipped

**Symptom.** A repository has a check that must pass before any task counts as done. The developer wrote that rule into a skill, and in one Claude Code session the check was skipped. The developer now plans to rewrite the line in ALL CAPS.

**Cause.** Skills are one of the ways to extend Claude Code, together with hooks, MCP, subagents, and plugins, and these mechanisms don't all give the same assurance. A skill is read by the model, which then decides what to do with it. The same is true of a prompt and of `CLAUDE.md`. These are called non-deterministic instructions, and none of them guarantees that a step always happens or that a forbidden action never does.

**Fix.** Move the rule to a deterministic form, meaning one that you configure and that the Claude Code harness applies instead of leaving it to the model. Hooks, deny rules, and managed settings work this way. A rule that can't bend should become a hook or a deny rule rather than a louder sentence. If a line is simply getting lost in a long file, shorten the file.

**What won't fix it.** Delegating the same task to a subagent, which is a helper Claude hands work to, doesn't produce a better answer. Subagents are worth their extra token cost for parallel work, for keeping noisy output away from the main conversation, and for independent review.

**Related symptom.** When Claude reports a task as finished and it isn't quite, the usual reason is that it had no way to verify its own work. Give it a check to run.